PrivateLink access to Claude Platform on AWS is set up by creating an interface VPC endpoint in the workspace's AWS region, using this service name format:

```text
com.amazonaws.{region}.aws-external-anthropic
```

The base URL stays the same for SDK clients and cURL. Its hostname, `aws-external-anthropic.{region}.api.aws`, is the service's private DNS name, and it resolves to the interface endpoint inside the VPC when private DNS is enabled on that endpoint.